**I've split a few Claude skills into multiple files using the menu pattern. My understanding is that each referenced file has to be an either/or branch, so Claude takes exactly one path. Correct?**

That restriction doesn't exist. In the "menu" approach, a skill's `SKILL.md` describes what is available and points to separate files by relative path. Anthropic's guide "How to create Skills" (November 19, 2025) says: "These separate files don't need to represent mutually exclusive paths." The key principle, according to the guide, is breaking content into reasonable chunks and letting Claude select what is needed based on the task at hand, so the files do not have to be designed as alternatives to one another.